Claude Code metrics need a running monitoring stack to arrive at before they can be queried in Prometheus. The Claude Code ROI guide in anthropics/claude-code-monitoring-guide brings that stack up with `docker-compose up -d`, once the configuration files have been obtained. Those files come from a separate GitHub repository, katchu11/claude-code-guide, which the guide fetches with this command:

```bash
git clone https://github.com/katchu11/claude-code-guide
```